Costs that rise in a test run right after Claude prompt caching is added may be an artifact of how the test was run. If the cache was not yet populated, the 1.25x charge for cache writes outweighs everything else and hides the benefit. Running the sample one request after another, and leaving the first request out of the measurement, fixes this. Those two steps give the Claude API test a warm cache, the condition under which a caching change can be judged.